**I'm on Pro, so Fable 5.2 just comes out of my normal limits like the other models, doesn't it?**

Not ordinarily. Claude Fable 5.2 is available on all paid Claude plans, so a Pro subscriber can use it, but how it draws on usage depends on the plan. As Anthropic explained on November 12, 2026, Pro plans don't include Fable 5.2 in their limits outside limited-time launch offers, so it runs on usage credits instead. The same holds for standard seats on Team plans and standard seats on seat-based Enterprise plans. Unless a limited-time launch offer is active, Fable 5.2 work on Pro is paid for with usage credits rather than counted against the plan's included limits.